**Exact match rules for the MCP server URL in Entra**

Keeping the path and leaving off the trailing slash are both required when an MCP server URL is registered in Microsoft Entra for use with a Claude connector. With an endpoint of `https://your-server.example.com/mcp`, neither the bare hostname nor a version ending in `/mcp/` is the right value, because the match has to be exact. The developer enters the URL on the protected API's app registration as an additional Application ID URI, under **Expose an API**.